**Q: I always took "deprecated" to mean "already gone". If an MCP feature is marked Deprecated, has it been dropped from the spec?**

No. In the Model Context Protocol (MCP) specification, a Deprecated feature is still part of the specification. It is scheduled for removal, and that status carries two recommendations, depending on where your project stands.

If you are writing a new implementation, it SHOULD NOT adopt the feature. If you maintain an existing implementation that already uses it, it SHOULD migrate before the feature's earliest removal, the point at which the feature becomes eligible to be taken out. For example, a brand-new server should not build on Logging, deprecated in revision `2026-07-28`, while an older server that uses Logging should move off it before the first revision released on or after 2027-07-28.